**Switching model or removing `context_management` after a thread rollover**

*Once the summary exists, I planned to strip the edit and possibly start the new thread on Claude Sonnet 4.5. Problems?*

Each change leads to a 400 error on a Claude API message thread that uses threshold compaction (beta). Any request containing a `compaction` block must carry the edit:

```json
"context_management": {
  "edits": [{ "type": "compact_20260112", "pause_after_compaction": true }]
}
```

The edit, in turn, requires a model that supports threshold compaction. Claude Opus 4.5, Claude Sonnet 4.5, and Claude Haiku 4.5 don't, and a request with the edit returns a 400 error on them. Keep the edit in place and pick a supported model such as `claude-opus-5-6`.